**How do I make a Managed Agents deployment run every Monday morning?**

I was about to set up my own cron job on a server to trigger it. Is there something built in?

**Answer:** There is. A Claude Managed Agents deployment, the configuration that runs an agent, takes a `schedule` block for recurring runs. The block has `type: cron`, an `expression` and a `timezone`. The Field monitor quickstart, which writes a weekly digest on a technical topic, uses the timing you want:

```yaml
schedule:
  type: cron
  expression: "0 9 * * 1"
  timezone: America/Los_Angeles
```

The cron expression `"0 9 * * 1"` means minute 0 of hour 9 on Mondays, so the deployment runs Mondays at 9:00 in the `America/Los_Angeles` timezone.